The tumblr-editorial-calendar skill is part of "Tumblr Posts Skills - Automations.app", a Claude marketplace plugin described as 14 practical Agent Skills. According to the listing, the skill does three things. It plans an achievable Tumblr publishing calendar, it distinguishes regular queue slots from fixed-time scheduling, and it preserves draft states.